**Q: I count seven tools on the Legal Data Hunter MCP server. Is that all of them, and what are their exact names?**

Seven is the number shown in Legal Data Hunter's Claude marketplace listing. The tools that its MCP server provides to Claude are:

- `search`
- `resolve_reference`
- `get_document`
- `discover_countries`
- `discover_sources`
- `get_filters`
- `report_source_issue`

The listing presents these as names. Separately, it describes what the plugin lets you do with its legal database: resolve loose citations such as ECLI, CELEX and case numbers, search with hybrid semantic + keyword filters, and fetch full document text. All seven tools belong to the one MCP server through which Legal Data Hunter says Claude reaches 23M+ documents from 160+ jurisdictions.